Background mode, a setting for Claude's computer use on a Mac, determines how Claude works with apps while the person is busy elsewhere. In this mode Claude performs three kinds of action: it clicks, it types, and it opens apps. The user keeps working in another window while those actions take place. Anthropic introduced the mode in beta on September 2, 2026.